**Prompt caching (Claude API)**

Prompt caching is a Claude API feature that stores context from a prompt so that later requests can reuse it. Because the stored material is kept for reuse, it becomes more practical to put additional information into the prompt. Detailed instructions and example responses are two kinds of such information, and including them helps improve every response that Claude generates.